An iOS developer installs everything on her Mac through Homebrew and prefers versions that have settled for a few days. Her deskmate wants every release of Claude Code the moment it exists. They assume that one of them must compromise.

Homebrew offers two casks (its installable packages) for Claude Code, each following a different release channel. The `claude-code` cask tracks the stable channel, which is typically about a week behind and skips releases with major regressions. That is her choice:

```bash
brew install --cask claude-code
```

The `claude-code@latest` cask tracks the latest channel and receives new versions as soon as they ship, which suits her deskmate. Neither cask auto-updates, so she runs `brew upgrade claude-code` and he runs `brew upgrade claude-code@latest` to pick up new versions.